An application that splits its `speed: "fast"` traffic between Claude Opus 5.5 and Claude Opus 5.6 draws on one allowance, provided it runs on a platform that offers fast mode for both models. Requests to either model count against the same limit, so moving traffic from one to the other adds no room. On such platforms, the two Opus versions share one fast mode rate limit.